While drawing an architecture diagram for a recipe-planning agent, a developer labels each run as throwaway, assuming the conversation vanishes once the agent finishes calling its outside tools. That label is wrong for Claude Managed Agents (beta).

A session in Claude Managed Agents is a stateful resource, and its transcript persists until you delete it. If he wants old runs gone, deleting them is a step he has to take.

Claude Managed Agents, including the MCP connector that links Model Context Protocol servers to agents, is not eligible for zero data retention (ZDR). There is one exception: self-hosted Managed Agents under Legacy ZDR. Outside that case, the diagram should show transcripts as stored data that lasts until deletion.